A finance controller at a media company already receives Claude invoices from Anthropic. A team now wants to use Claude inside a partner's platform, and she asks whether that usage can be billed by Anthropic too.

With Tines 3B, an enterprise AI platform powered by Claude, it can, through linked billing, which is in beta. One condition applies: Anthropic must bill the company's Claude Platform organization directly. If so, the company can link that organization in Tines 3B, and Anthropic then bills it for the Claude usage there. Her first check is therefore who bills the Claude Platform organization. The link covers Claude usage, and any subscription that Tines 3B charges is billed separately.